A Claude survey is shown to each user once and takes about 90 seconds to complete. Users answer one question at a time on a small card that appears in Cowork or chat. Dismissing that card counts as declining the survey. Surveys, which an organization's admins use to ask how people are working with Claude, are in beta for Enterprise plans.